# Trace: one turn, three responses, two client tool calls

This trace follows an inventory assistant on the Claude API that uses `claude-sonnet-5-6` with Resumable Messages (beta, header `resumption-2026-10-08`). The feature lets a turn pause and continue with a resumption token. The assistant has two client tools, meaning tools that the application runs itself: a stock lookup and a price lookup.

**Response 1 pauses.** It holds a finished text block and a finished `tool_use` block for the stock lookup. It stopped partway through a second call, the price lookup. The application runs nothing. It leaves the half-written call unparsed and resumes with the token, sending back the text block and the complete `tool_use` block. No `tool_result` accompanies them, because the turn is only paused.

**Response 2 pauses too.** The price lookup is now a complete `tool_use` block. The application again holds off on execution and sends both complete calls back with the other complete blocks.

**Response 3 ends with `stop_reason` `tool_use`.** It contains no `tool_use` block, which is allowed. The calls to run are the ones from all responses of the turn, leaving out skipped calls. Neither lookup was skipped here, so the application runs the stock lookup from response 1 and the price lookup from response 2.

**The next request reports results.** It adds a new `user` message with two `tool_result` blocks, one per executed call. `resumption` stays enabled as `{"type": "enabled"}`, and the token is left out.

An application that inspected only response 3 would have found no calls and left both lookups undone.